# Code review: handling `null` in the default managed settings response

A Python script summarizes the parsed JSON body returned by `GET /v1/organizations/claude_code/managed_settings/rbac_group_default`. That endpoint is part of the Claude Code Managed Settings API (beta, Claude Enterprise organizations only) and returns the organization's default Claude Code managed settings. The submitted function:

```python
def describe(body):
    if body["settings"] is None:
        return "No default settings are set"
    return "Defaults last changed at " + body["updated_at"]
```

**Comment 1 (blocking).** The first branch assumes too much. In a `BetaClaudeCodeRBACGroupDefaultManagedSettings` object, `settings` is `null` either because no defaults are set or because the stored document has become unreadable. This function would report an unreadable document as absent, and it would keep doing so, since such a document shows as `null` until it is replaced.

**Comment 2.** The response already holds what is needed to separate the cases. `updated_at` is `null` only when nothing is set. A timestamp next to a `null` `settings` value therefore means that a document is stored but cannot be read.

**Comment 3 (minor).** `updated_at` is an RFC 3339 date-time string such as `"2019-12-27T18:11:19.117Z"`, so the concatenation works. The object's third field, `type`, is always `claude_code_rbac_group_default_managed_settings` and gives nothing to branch on.

Suggested revision:

```python
def describe(body):
    if body["settings"] is not None:
        return "Defaults last changed at " + body["updated_at"]
    if body["updated_at"] is None:
        return "No default settings are set"
    return "Default settings document is unreadable"
```